In the Vybit Notifications plugin for Claude, seven tools concern public vybits and subscriptions. A vybit is a notification endpoint on the Vybit platform. Two of the tools name public vybits, and five name subscriptions:

```
vybits_browse_public
vybit_get_public
subscription_create
subscriptions_list
subscription_get
subscription_update
subscription_delete
```

The marketplace listing describes the matching capability as "browse and subscribe to public vybits."